An embedding model converts information into vector representations. In a customer support chatbot built on Claude, that conversion allows dynamic retrieval: the system finds the information relevant to the current query and avoids including all possible context in every prompt. The outcome is a more scalable and responsive system. Models from Voyage AI by MongoDB are one example, and the overall pattern is part of Retrieval Augmented Generation (RAG).